**I'm new to OpenSSL. How do I generate the certificates for the self-hosted Agent Proxy in Claude Code?**

Anthropic's setup guide for the self-hosted Agent Proxy (public beta) supplies a bash CA script that does the OpenSSL work. Save it as a file on the proxy's Linux VM, then edit its `PROXY_SAN` variable to the address that your runners connect to, written as `DNS:<host>` or `IP:<address>`. The line to change looks like this:

```bash
PROXY_SAN='DNS:<proxy-host>'
```

Run the file as root with `bash`. One run produces three things: the interception certificate authority (CA), the serving CA, and the listener certificate. Each is valid for five years (`-days 1825`). When the last line printed is `OK`, the certificate verified and the files are in place.